To read a list of existing federation rules from a Terraform configuration, look at a read-only attribute list called `items`, where each entry describes one rule: the issuer it trusts, its match conditions, its target and more. That list comes from the `anthropic_federation_rules` data source. It belongs to Anthropic's Terraform provider, currently a public beta, whose only official source address is `anthropics/anthropic`.